Pod IP address exhaustion turned out to be the reason Kubernetes clusters had stopped scheduling pods during an outage handled by Anthropic's Data Infrastructure team. The team found it by sharing dashboard screenshots and following menu-by-menu guidance through Google Cloud's UI, then received exact commands for creating a new IP pool and adding it to the cluster. Anthropic reported on July 24, 2025 that this help saved 20 minutes and came from Claude Code.